**I spend most of my day in Claude Code. Is there a Claude API client that plays well with it?**

The `ant` CLI fits that description. Anthropic launched it on April 8, 2026 as a command-line client for the Claude API, and native integration with Claude Code was one of its three announced benefits. The second was faster interaction with the Claude API. The third was versioning of API resources in YAML files, so those resources could be described in files and versioned. CLI stands for command-line interface, and `ant` is the client's name.